Fine-grained tool streaming works on both variants of Claude Models on Google Cloud, the Anthropic managed one and the Google managed one. The feature streams a tool's input to the client while Claude generates it, without the server first buffering or validating the JSON. On either variant its status for the Messages API is Available, and it covers all models.